`BetaMessageParam`, imported from `anthropic.types.beta`, types the history list in the Python SDK pattern for on-demand compaction, the Claude API beta that returns a conversation summary instead of a reply. The list is passed to `client.beta.messages.create` with the beta value and the `compaction` argument, and `response.stop_reason` shows the outcome, `"compaction"` when the summary block is returned.

```python
import anthropic
from anthropic.types.beta import BetaMessageParam

client = anthropic.Anthropic()

history: list[BetaMessageParam] = [
    {"role": "user", "content": "Help me plan a vegetable garden."},
    {"role": "assistant", "content": "Start with three beds: greens, roots, and tomatoes."},
]

response = client.beta.messages.create(
    model="claude-opus-5-6",
    max_tokens=16000,
    betas=["compact-2026-09-04"],
    messages=history,
    compaction={"type": "summarize"},
)
print(f"Stop reason: {response.stop_reason}")
```